**My driver blocks some page loads and auto-closes native dialogs. How do I tell the Anthropic SDK that happened?**

Add entries to `state_changes` in your state report, which the beta browser toolset class (`BetaAbstractBrowserToolset20260801`) collects from `_browser_state` in Python or `browserState` in TypeScript. Use one entry per navigation your request hook blocked and one per native dialog you dismissed.

In Python the entries are:

```python
anthropic.tools.browser.BetaNavigationRefused()
anthropic.tools.browser.BetaDialogDismissed(kind=..., message=...)
```

In TypeScript they are plain objects:

```typescript
{ type: "navigation_refused" }
{ type: "dialog_dismissed", kind, message }
```

The refused navigation takes no arguments, while the dismissed dialog carries a `kind` and a `message`.